**Falling back from PHP when the API provider lacks server-side support**

Some API providers do not support server-side fallbacks, and for those the Anthropic PHP SDK supplied a client-side fallbacks middleware on 2026-07-01, in version 0.35.0. The server-side kind, which applies on refusal, had been supported since 2026-06-09 and version 0.28.0. Both kinds were extended on 2026-07-24: more client-side fallback credit token types and a server-side fallbacks default option shipped as part of version 0.40.0.